A food delivery company has one Slack workspace with channels for each city. The operations developer wants Claude to behave uniformly everywhere, while the Lisbon channel keeps a few extra directions of its own. The worry is that the two levels will overwrite each other.

The Claude Tag API (beta, Claude Enterprise organizations only) handles this through workspace-level settings. A Claude Tag setting, such as the model or whether Claude is on, changed on a workspace takes effect in every channel that has no value of its own. A channel that sets its own value keeps it.

Instructions work differently. A channel's instructions are added to the workspace's, so both apply in Lisbon. The developer can put company-wide instructions on the workspace, using the Python SDK's `client.beta.organization.claude_tag.slack_workspaces.update`, and keep only the local additions on the channel.